# How to keep Claude Code output past the cleanup cutoff

Claude Code runs a cleanup sweep that deletes session data older than the `cleanupPeriodDays` setting, which defaults to 30 days. To keep a result longer, find it and put it somewhere the sweep doesn't cover.

1. **Collect files saved with `/copy`.** The command saves files such as `response.md` in Claude Code's temp directory. On v2.1.361 or later they are deleted once older than `cleanupPeriodDays`, so move the ones you want out of the temp directory.

2. **Check reports and planning files.** `/insights` writes `report.html` and timestamped copies of the report to `~/.claude/usage-data/`, next to the cached per-session analysis data used to build them. Plan mode writes to `plans/`, the task tools write lists to `tasks/`, large pastes go to `paste-cache/`, and mods that Claude wrote go to `dev-mods/<session>/`. Every one of these ages out.

3. **Look in the project's folders.** Files Claude saved from a connector are in `~/.claude/projects/<project>.<hash>/connector-downloads/`. Under `projects/<project>/<session>/`, `tool-results/` has large tool outputs spilled to files, messages of yours that were too long to send in full, and full-size copies of images returned by MCP tools. Its neighbor `mcp-tasks/` has the results of finished MCP tasks Claude hasn't read yet, plus what a resumed session needs to follow running ones. All three are swept.

4. **Rescue set-aside plugin data.** If your organization replaced a plugin marketplace with one of the same name, the data directories of its plugins are now in `~/.claude/plugins/data/.set-aside/`. Their age counts from the day Claude Code moved them, and a shorter `cleanupPeriodDays` in project settings doesn't apply. Move any you need elsewhere before the sweep deletes it.